Members of a postcard-swapping site earn a trivia fact about the country each card came from. The C# developer needs the smallest working call: one question out, one reply back, with no conversation history.

The Messages API covers this through the Anthropic C# SDK. A `MessageCreateParams` object names the model, sets `MaxTokens`, and lists the messages, here a single `UserMessageParam` holding the question. It is passed to `client.Messages.Create`, which is awaited:

```csharp
using Anthropic;
using Anthropic.Models.Messages;

AnthropicClient client = new();

var parameters = new MessageCreateParams
{
    Model = "claude-opus-5-6",
    MaxTokens = 16000,
    Messages = [new UserMessageParam { Content = "What is the capital of France?" }]
};
var response = await client.Messages.Create(parameters);
```

`Anthropic.Models.Messages` holds the non-beta types that match the `client.Messages` path. The reply text is read with `response.Content.Select(b => b.Value).OfType<TextBlock>()`.